**My app won't start in a Claude Code worktree because `.env` is missing**

Every time Claude Code makes a worktree I have to copy `.env` and `.env.local` over by hand. Why aren't they there, and can this be automated?

A worktree is a fresh checkout, so untracked files from your main repository don't come with it. Put a file named `.worktreeinclude` in your project root, and Claude Code will copy the matching files whenever it creates a worktree with git:

```text
.env
.env.local
```

Patterns follow `.gitignore` syntax. A file has to meet two conditions to be copied: it matches one of your patterns, and it is gitignored. That second requirement means tracked files never get duplicated.